A CMEK key has three possible homes: AWS KMS, Google Cloud KMS, and Azure Key Vault. CMEK stands for customer-managed encryption keys, the feature through which Anthropic encrypts certain data at rest that Claude stores using a customer's key. The customer creates that key in its own instance of whichever service it picks. The Claude product affects the choice: Claude Models on Google Cloud (Anthropic managed) uses Google Cloud KMS, and Claude Platform on AWS uses AWS KMS.